**Q: I'm curious how people actually phrase requests to Jotform App Builder in Claude. Are there examples of what to type?**

There are. The Claude marketplace listing for the Jotform App Builder connector illustrates its uses with sample prompts written in everyday language. For building something new, it offers: "Create a menu app for my restaurant with food categories, prices, and online ordering". For changing an app that already exists, it offers: "Open my 'Employee Onboarding' app and add a welcome page, onboarding form, and resource section for new hires". The first prompt describes the kind of app and the features wanted. The second refers to the existing app by its name and then lists what to add to it.